# Questions and answers: what SEP-1302 asked of existing MCP groups

SEP-1302 (created 2025-08-05, status Final) formalized Working Groups, which produce deliverables, and Interest Groups, which discuss and define problems, in Model Context Protocol (MCP) governance. The answers below describe the design as accepted, not later changes.

**Did an active group have to change how it worked?**
No major change to day-to-day work was proposed. The expectations set for Interest Groups and Working Groups were ones that active groups would easily meet so long as they kept doing what they were doing.

**What did "migration" involve, then?**
It involved little: acknowledging the SEP and the expectations for the group, plus a methodology for possible eventual retirement. For some groups the suggestion was immediate retirement instead.

**Were groups consulted?**
The plan was to ping each group once the SEP was approved and confirm that it agreed with the migration plan.

**Did a Working Group need to find an Interest Group to sponsor it?**
It did not. A rule that each Working Group be owned or spawned by a "sponsor" Interest Group was considered and rejected, both to avoid a new layer of governance and to stay in line with how the less formal groups already worked.

**Why were facilitators introduced?**
Many working groups under the old Community Working Groups (CWG) and Steering models had gone stale. SEP-1302 responded with the formal concept of facilitators, who shepherd or speak for a group, along with optional maintainers and a right for community moderators to retire groups. With at least informal leadership in each group, a moderator could easily retire it if everyone agreed.